Priya runs a platform team and has written a startup script that copies her repository's procedure files into each agent's prompt by hand. Claude Managed Agents does that job itself. When a session mounts a GitHub repository, the harness scans the repository's root `.claude/skills/` directory at session start. For every skill it finds (a directory holding a `SKILL.md` of instructions), it injects three things into the agent's system prompt: the skill's name, its description and its path inside the sandbox.

One condition decides whether Priya can delete her script. Repository skill discovery works only on Anthropic-hosted environments, the `anthropic_cloud` type. Self-hosted sandboxes don't clone GitHub repositories, so the feature is out of scope there. The Python SDK calls involved live under `client.beta` and pass `betas=["managed-agents-2026-04-01"]`.